**Claude compaction with preserved thinking: is it in beta, and which platforms and models have it?**

It's in beta on every platform that offers it, and the beta header is `compact-2026-09-04`. Those platforms are the Claude API, Amazon Bedrock, Claude Platform on AWS, Claude Models on Google Cloud (Google managed) and Microsoft Foundry.

Nine models are supported:

- `claude-fable-5-2`
- `claude-mythos-5-2`
- `claude-fable-5-1`
- `claude-mythos-5-1`
- `claude-opus-5-6`
- `claude-opus-5-5`
- `claude-sonnet-5-6`
- `claude-sonnet-5-5`
- `claude-haiku-5-5`

Preserved thinking means that the model checks earlier thinking blocks against the conversation they came from. An API-written compaction summary can pass that check, so thinking in the turns kept after the summary can stay valid.